**Value rules for `headers:` in the Claude apps gateway**

The `headers:` map on an upstream in `gateway.yaml` adds fixed headers to the requests the Claude apps gateway sends to that provider. Each value has to be printable ASCII text, and it can't begin or end with a space. A number, `true`, or `false` needs quotes so that YAML reads it as text:

```yaml
    headers:
      x-source: claude-apps-gateway
      x-team-id: "42"
```

The setting is available when every gateway replica runs Claude Code v2.1.277 or later.